**Offline installer and SSH remote sessions to Linux hosts (Claude Desktop on 3P)**

The offline installer for Claude Desktop on third-party (3P) is a package built for networks that can't reach `downloads.claude.ai`. It also covers SSH remote sessions, in which Claude Desktop connects to another machine, the host, over SSH. When that host runs Linux, setting it up requires no access to `downloads.claude.ai` from either the user's device or the host. This coverage stops at Linux: it does not apply to macOS hosts or Windows hosts.